# Decision guide: reorder or remove a model in Claude Desktop on 3P

An administrator of Claude Desktop on third-party (3P) can steer users toward a newer model by editing `inferenceModels`, the list that fills the model picker and whose first entry is the default.

## Put the new model first when users may keep alternatives

With version 20.12914.0 or later, the new default replaces earlier choices once, at the latest on the next app start, and users can switch again. A device that receives the change before the user has started that version sees no replacement.

Expect some users to stay where they are:

- Opus or Haiku users, when one Sonnet default follows another (the same-family case)
- users on another region or gateway route, such as `eu.anthropic.` when the default becomes `global.anthropic.`
- users on a gateway alias like `claude-smart` or on an application inference profile
- new work in projects and Code folders, which uses the model last picked there

The model a user saved in **Settings** for new projects is also unchanged.

## Remove the old model when work must leave it

With version 20.10192.0 or later, Claude Desktop moves work off a model that has left the list, and it gives the user no prompt, just as when it switches after an overload or failure. Chats, tasks, scheduled tasks, projects, and Code sessions continue on a same-family model of equal or newer version: the entry marked `isFamilyDefault`, or else the newest.

The default model is used when no such model is listed or when `alwaysStartWithDefaultModel` is `true`. From version 20.24353.0, a project chat's thread tries the model saved in the project's settings first, regardless of that key.